**What do I lose, model-wise, on Claude Platform on AWS versus the Claude API if my app depends on thinking surviving compaction?**

Only the two Mythos models. Compaction and preserved thinking is a Messages API beta (header `compact-2026-09-04`) under which thinking blocks in turns kept after an API-written summary can stay valid. The Claude API lists nine models for it. Drop Claude Mythos 5.2 and Claude Mythos 5.1, and you have the seven that Claude Platform on AWS supports: Claude Fable 5.2, Claude Fable 5.1, Claude Opus 5.6, Claude Opus 5.5, Claude Sonnet 5.6, Claude Sonnet 5.5 and Claude Haiku 5.5.

Amazon Bedrock is a separate platform with a shorter list of four, so don't apply these seven there.